**No password prompt for an SSH host in Claude Desktop**

If Claude Desktop's built-in SSH client connects to a host and never offers a password or one-time code prompt, the host's key may be going unchecked. Signing in to that kind of host takes a key or the SSH agent. The situation arises from a specific combination in the host's entry, which has no `RevokedHostKeys`, points `UserKnownHostsFile` at `none` or `/dev/null`, and sets `StrictHostKeyChecking no`:

```
UserKnownHostsFile none
StrictHostKeyChecking no
```